A freelance designer works in Figma and tracks her projects in Notion. She has started drafting her own instructions to tell Claude how to work with both tools, and she suspects that someone has already done this better.

Partner skills cover this case. Skills are folders of instructions, scripts, and resources that Claude loads for specialized tasks, and the Skills Directory features professionally built ones from partners such as Notion, Figma, and Atlassian, among others.

Each partner skill is designed to work with that partner's MCP connector. MCP, the Model Context Protocol, connects Claude to external services and data sources, so pairing the Figma skill with the Figma connector enables an integrated workflow. The designer can open the directory from Claude's skills page by clicking "+" and then "Browse skills". Skills require code execution to be enabled.